**Q: How do I turn on web search in a Messages API call? What's the config?**

Add one entry to the request's `tools` list. It needs two fields. The `type` field selects the version of the web search tool, and the `name` field is always `web_search`, whichever version you pick.

```json
{
  "type": "web_search_20260209",
  "name": "web_search"
}
```

The version above, `web_search_20260209`, is the one used in a Claude Academy demo recorded in September 2026 on Claude Sonnet 5 (`claude-sonnet-5`). Anthropic's tool reference lists the current versions, so copy the `type` value from there. Not every cloud platform offers web search.